**`.claude/settings.local.json` in Claude Code**

`.claude/settings.local.json` is the Claude Code settings file for one person in one project. Environment variables placed under its `env` key affect only you, and only while you work in that project. Whether git ignores the file depends on how it came about. Claude Code gitignores it when it saves a setting there. A file you created by hand needs you to add it to your gitignore yourself.